Two addresses sit in the notes of a developer wiring up traces for an auction-house catalog writer built on Claude: a base gateway address and a longer, complete address for traces. She isn't sure which to enter where.

A destination in Claude Platform's OpenTelemetry export (the settings that point the Claude API at an observability platform) has a field for each. **OTLP endpoint URL** takes the base HTTPS URL with a hostname, and a path prefix is allowed, as in `https://gateway.example.com/otlp`. The API adds `/v1/traces` itself, so she must not type that suffix.

**Traces endpoint URL**, optional and found under **Advanced** in the **Traces** section, takes a full URL such as `https://gateway.example.com/custom/traces`. She sets it only when the platform receives traces somewhere other than the base URL plus `/v1/traces`. The API then uses that URL instead, and its host must match the OTLP endpoint URL's host.